**Retiring one tool and offering another while a conversation runs**

An agent moves from research to deployment and needs a different set of tools. On Claude models with preserved thinking, including Claude Opus 5.6, rewriting the `tools` array would invalidate the thinking from the research phase. The application instead appends the change as a system message and sends the beta header that fits its case. That message holds a `tool_removal` block for a tool going away or a `tool_addition` block for one arriving, including tools from a newly connected plugin or MCP server.